**Can I narrow the Activity Feed to just the times Anthropic staff viewed our data? We're on Claude Platform on AWS.**

Yes, with an optional filter in the query string. Those records are Access Transparency events of type `anthropic_access`, and this request to the Compliance API Activity Feed returns only them:

```http
GET /v1/compliance/activities?activity_types%5B%5D=anthropic_access
Host: aws-external-anthropic.{region}.api.aws
anthropic-version: 2023-06-01
```

Here `{region}` is the region of one of your workspaces. Leave `%5B%5D` exactly as written. It's the URL-encoded form of the square brackets, and since the request is signed with your AWS credentials, sending the brackets unencoded makes the signature fail to match.